# Where the threads of a Claude Code project run

In Claude Code Projects, a public beta on Pro, Max, Ultra, Team and Enterprise plans, Claude carries out each task in a thread. A thread is a cloud session unless you let Claude run it on your machine. For that second case the project uses Remote Control, the feature that connects claude.ai to a Claude Code session running on your computer. The location doesn't change who is in charge of the thread: in the cloud or on your machine, Claude starts it and tracks it.

This separates threads from sessions you launch yourself. A session you start in your terminal or IDE stays outside your projects, even though it also runs on your computer. You can bring its work into a project, and the same holds for a cloud session you started yourself.

## Isolation

Local sessions can be kept apart with worktrees. A worktree gives each local Claude Code session its own working copy of a repository. Cloud threads have no need for them, because each cloud thread clones its repositories into its own cloud sandbox and works on its own branch.

## The sandbox between turns

A cloud thread's sandbox pauses between turns and resumes when the thread continues. Resumption is not guaranteed. If the sandbox can't be resumed, the thread carries on from a fresh clone of the repository, and changes that were never committed can be lost. On long tasks, such as a refactor that spans many turns, ask Claude to commit and push work in progress so that the work is on the branch when a fresh clone is made.